Adding more keys, or spreading calls over linked organizations, gives an integration no extra throughput on `/v1/compliance/*`, since all of that traffic draws on one pool. The pool belongs to the parent organization and holds 600 requests per minute, which is the Compliance API rate limit on Claude Platform. Calls to remote session endpoints are also subject to an additional budget, something that local session endpoints do not carry.